**Lab exercise: watch a Claude Managed Agents agent gain a version (Java SDK)**

This exercise assumes a `client` built with `AnthropicOkHttpClient.fromEnv()` and an `agent` returned earlier by `client.beta().agents().create(...)`. Managed Agents calls in the Java SDK are reached through `client.beta()`. An agent is the persistent object that holds the model, system prompt and tools.

**Step 1: predict.** Write down what you expect to happen to the agent's current version when its system prompt changes.

**Step 2: change the prompt.**

```java
import com.anthropic.models.beta.agents.AgentUpdateParams;

var updatedAgent = client.beta().agents().update(agent.id(), AgentUpdateParams.builder()
    .version(agent.version())
    .system("You are a helpful coding agent. Always write tests.")
    .build());
System.out.println("New version: " + updatedAgent.version());
```

Find the two places where the agent is identified. Its ID stands outside the builder as the first argument of `update`, and its current version goes inside the builder through `.version(agent.version())`.

**Step 3: read the history.**

```java
for (var version : client.beta().agents().versions().list(agent.id()).autoPager()) {
    System.out.println("Version " + version.version() + ": " + version.updatedAt());
}
```

The `autoPager()` call is what allows a for-each loop to walk every version. Each line of output pairs `version()`, which identifies the entry, with `updatedAt()`, which says when it was updated.

**Step 4: compare with your prediction.** If you expected the original version to be rewritten, revise your answer. An agent is immutable per version, so an update that changes the agent produces a new version and leaves the existing one unedited. The value printed in step 2 is that new version.